Sam is writing his first bash script to vet deployments made by Claude Code and is stuck on two things: how the script learns what Claude is about to do, and how it answers.

He is writing a `PreToolUse` hook, a script that runs before a tool call. It reads JSON from standard input. There, `.tool_name` is the tool being called, such as `mcp__deploy-prod__release`, and `.tool_input` holds the inputs Claude passes to that tool, such as `version` and `ticket`:

```bash
jq=/usr/bin/jq
input=$(cat)
tool=$("$jq" -r '.tool_name' <<<"$input")
version=$("$jq" -r '.tool_input.version' <<<"$input")
```

To answer, the script prints JSON like this and exits 0:

```json
{
  "hookSpecificOutput": {
    "hookEventName": "PreToolUse",
    "permissionDecision": "ask",
    "permissionDecisionReason": "This ships 4f2c9e1 to staging. Approve only if you own this release."
  }
}
```

The `permissionDecision` value is one of `allow`, `ask`, or `deny`.